**What choices do I actually have for getting a KMS key ready for Claude? Console vs CLI, region, new vs old key, that kind of thing.**

For customer-managed encryption keys (CMEK) with AWS KMS, you can decide all three:

- **Tool:** create the key in the AWS KMS console or with the AWS CLI.
- **Region:** any AWS commercial region works, and `us-east-2` gives the lowest latency.
- **New or existing key:** a key you already have in AWS KMS can be reused by replacing its key policy.

Reuse comes with one caveat. If the existing key already protects Claude data, the replacement policy needs one more statement beyond the standard three.